**Worked example: saving a session's output file, then deleting the session (PHP)**

Suppose a Claude Managed Agents session with the ID `sesn_abc123` has finished a job and written a text file. A PHP script needs to copy that file to local disk and then remove the session. The Claude PHP SDK does this in three calls, all on the beta surface.

```php
use Anthropic\Client;

$client = new Client();
$sessionId = 'sesn_abc123';

$files = $client->beta->files->list(
    scopeID: $sessionId,
    betas: ['managed-agents-2026-04-01'],
);

$content = $client->beta->files->download($files->data[0]->id);
file_put_contents('output.txt', $content);

$client->beta->sessions->delete($sessionId);
```

The first call lists the files that belong to the session. It goes through `$client->beta->files`, and two named arguments shape it. `scopeID` holds the session ID, which tells the list whose files to return, and `betas` holds the value `managed-agents-2026-04-01`.

The second call fetches one file. `download` takes a file ID, and that ID comes from the list result: `$files->data[0]->id` is the ID of the first entry. The returned value goes straight to PHP's `file_put_contents`, which writes it to `output.txt`. A session with several files would need one `download` call for each ID that the script wants.

Last, `$client->beta->sessions->delete` removes the session, and the session ID is its argument. The script runs this step after the download, so the local copy already exists by the time the session is gone. Note that the same session ID appears as a named `scopeID` in the file listing and as a plain positional value in the delete.